Testing an agent takes three things: tools for it to call, data behind those tools, and some means of checking what changed. The reason is that an agent acts on systems across many steps. Simpler designs need less, since the output of a single LLM call can be compared with an expected output, and a workflow, whose path is set in code, allows the same comparison step by step. Anthropic draws this distinction in "Don't let infrastructure slow down your agent build."